A catering marketplace writes its internal MCP (Model Context Protocol) server in Python, with Pydantic models generating the tool schemas. An order contains a nested `Address` model, and the generated schema moves it to a separate definitions block and points at it.

That shape cannot be declared as is in Claude Managed Agents (beta). Wrapped MCP tools become custom tools, served by a self-hosted sandbox worker, and a custom tool's `input_schema` rejects reference keywords such as `$ref` anywhere. When a generator like Pydantic factors schemas into `$defs`, the developer inlines them before declaring the tool. The address definition moves to the spot where the reference stood:

```json
{
  "type": "object",
  "properties": {
    "address": {
      "type": "object",
      "properties": {
        "street": { "type": "string" },
        "city": { "type": "string" }
      }
    }
  },
  "required": ["address"]
}
```

Keywords such as `title` and `additionalProperties` are accepted and can remain.